# Lab exercise: a TypeScript query builder for Claude Academy enrollments

**Goal.** Build the query string for the Admin API call `GET /v1/organizations/academy/enrollments`, which lists members' Claude Academy course records (enrollments).

**Background.** Every parameter is optional. A bare request sorts by `created_at` in `desc` order and returns 20 enrollments per page. The alternatives are `order_by=updated_at`, `order=asc`, and a `limit` anywhere from 1 to 1,000.

**Task.** Accept an optional start time, end time and page token. A sample solution:

```typescript
function buildQuery(opts: { from?: string; to?: string; page?: string }): string {
  const q = new URLSearchParams({ limit: "1000" });
  if (opts.from || opts.to) {
    q.set("order_by", "updated_at");
    q.set("order", "asc");
  }
  if (opts.from) q.set("updated_at[gte]", opts.from);
  if (opts.to) q.set("updated_at[lt]", opts.to);
  if (opts.page) q.set("page", opts.page);
  return q.toString();
}
```

**Points to check in your version.**

1. Either bound switches the sort. All four `updated_at` filters need `order_by=updated_at`, so an end time alone must set it too.
2. Lower bounds are `updated_at[gte]` and `updated_at[gt]`, which give a time to read from. Upper bounds are `updated_at[lte]` and `updated_at[lt]`, which give a time to read to.
3. Callers pass times with a time zone, in the style of `2026-10-08T18:04:10Z`. A value such as `2026-10-08T18:04:10` lacks one.
4. The lower bound is loose: the two "read from" filters can also return enrollments whose last change came slightly before the given time. Code that consumes the results must tolerate those records.
5. For each later page, call `buildQuery` again with the same `from` and `to`, and put the previous response's `next_page` value in `page`. The filters and order must not change between pages. Stop when `next_page` is `null`, which marks the last page.